Writing an email as a draft through the Zoom Mail API starts with a POST to `/emails/mailboxes/{email}/drafts` (`create_draft_email`), and a GET on that path lists the draft folder (`list_draft_emails`). A single draft at `/emails/mailboxes/{email}/drafts/{draftId}` is read with GET (`get_draft_email`), updated with PUT (`update_draft_email`) and removed with DELETE (`delete_draft_email`). Sending it out takes a POST to `/emails/mailboxes/{email}/drafts/send` (`send_draft_email`). The Zoom plugin's Mail reference groups these operations under the Drafts tag.